**Can Sonnet 5.6 advise Opus 5.6, Opus 5 or Fable 5?**

*`claude-sonnet-5-6` worked as an advisor for my `claude-sonnet-5-6` requests. Can I reuse it for my other 5-series models?*

Not for the ones in your title. In the Claude API advisor tool (beta), six executors (the request's `model`) share a group: `claude-opus-5-6`, `claude-sonnet-5-6`, `claude-opus-5-5`, `claude-opus-5`, `claude-fable-5` and `claude-mythos-5`. All six accept these nine advisors in the tool's `model` field:

`claude-mythos-5-2`, `claude-fable-5-2`, `claude-mythos-5-1`, `claude-fable-5-1`, `claude-mythos-5`, `claude-fable-5`, `claude-opus-5-6`, `claude-opus-5-5` and `claude-opus-5`.

Your pairing worked because a `claude-sonnet-5-6` executor additionally accepts itself as advisor. The other five executors in the group don't accept `claude-sonnet-5-6`, and that invalid pairing returns `400 invalid_request_error`. Pick one of the nine if you want a single advisor across all six.